Searching the connectors directory for Shopify's wallet turns up no entry for it, and that is expected. The wallet comes as a built-in part of Claude Duet, the research preview available to Pro and Max plans in the US. A user who wants approved purchases paid this way therefore opens Claude Duet and connects Shop Pay from there instead of from the directory.